"Latency Optimization on the Claude API," a Claude Cookbook published November 2, 2026, chooses an agent setting separately for each product, because its test found no configuration that was fastest on every measure. The chat agent is ranked by p50 (median) time to last token, or TTLT, the time needed to receive the entire final response. The phone line is ranked by p90 (90th percentile) time to first token, or TTFT, the time before any response from the model appears. For each product, the winner is the fastest setting that still meets the 95% quality bar.